Moneytree, a plugin in the Claude marketplace for exploring financial data through conversation, provides eight tools. Its listing gives them in this order:

- `list-accounts`
- `list-balances`
- `list-categories`
- `list-institutions`
- `list-investments`
- `list-transactions`
- `list-unusual-transactions`
- `list-utilities-insights`

Every one of the eight names starts with the prefix `list-`.